Some email requests call for a search specialist: locating particular messages or a category of messages, combining several criteria in one complex search, or narrowing results step by step through progressive refinement. The same holds for lookups by topic, sender, date range or content, and for a comprehensive sweep of the whole email history. For all of these cases, the `CLAUDE.MD` guide in the email-agent demo of Anthropic's anthropics/claude-agent-sdk-demos repository directs the agent to the subagent named `inbox-searcher`.